Car-wash franchises forward their customer reviews to a scoring service, which returns a rating from one to five for each. Claude does the scoring on Claude Platform, franchisees can't type instructions, and the service enforces that only the number comes back. The developer has begun vetting every franchise, one by one, before offering Enterprise Frontier Safeguards (EFS).

Most of that vetting isn't required. The scorer is a non-promptable offering, one where the product determines what Claude can be used for. With EFS on Claude Platform, such an offering can serve all of its end customers, which here means all the franchises.

The exception is specific: end customers who store their own safety data and review their own Safety Cases do have to be eligible. The developer checks only those franchises. This rule is for Claude Platform itself; on a cloud platform, including Claude Platform on AWS, start with the requirements for each kind of offering.